# Worked example: printing streamed text from the C# tool runner

A console program should ask `claude-opus-5-6` "What is 15 + 27?", let the model use a sum tool, and show text as it arrives. The C# SDK's tool runner, a beta helper that runs tools and handles the request/response cycle, supports this.

First, build the runner. `client.Beta.Messages.ToolRunner` takes a `MessageCreateParams` and then the list of tools. Nothing in the parameters mentions streaming. In C#, streaming starts when you call `runner.Streaming()`, which returns a nested async sequence containing one inner stream for every API call.

```csharp
var client = new AnthropicClient();
// calculateSumTool is defined elsewhere
var runner = client.Beta.Messages.ToolRunner(
    new MessageCreateParams
    {
        Model = Model.ClaudeOpus5_6,
        MaxTokens = 1024,
        Messages = [new BetaUserMessageParam { Content = "What is 15 + 27?" }],
    },
    [calculateSumTool]
);

await foreach (var stream in runner.Streaming())
{
    await foreach (var streamEvent in stream)
    {
        if (
            streamEvent.TryPickContentBlockDelta(out var deltaEvent)
            && deltaEvent.Delta.TryPickText(out var textDelta)
        )
        {
            Console.Write(textDelta.Text);
        }
    }
    Console.WriteLine();
}
```

Two `await foreach` loops mirror the nesting: turns outside, events inside. The `if` filters in two steps. `TryPickContentBlockDelta` succeeds when the event is a content block delta, and `Delta.TryPickText` succeeds when that delta carries text. Only events that pass both checks reach `Console.Write(textDelta.Text)`. The `Console.WriteLine()` after the inner loop ends the line when a turn's stream is exhausted.

Java and Ruby follow the same method-on-the-runner style, with `streaming()` and `each_streaming`.